**Edited `.env` with new cloud credentials, restarted the Compose stack, and self-hosted Claude Managed Agents didn't pick them up. What did I miss?**

A restart is the wrong step after that edit. On Docker Compose, restarting does not reread `.env` or `docker-compose.yml`, so when supplying the credential touched either file, run this instead:

```bash
docker compose up -d
```

The complete procedure for switching the inference provider (the service that receives the server's model calls) on a self-hosted Claude Managed Agents server has four parts:

1. Add the provider's `inference` settings to the server's settings file.
2. Supply the credential that the provider expects.
3. Restart your servers, or use the command above if step 2 changed one of those two Compose files.
4. Check the provider.